**Why a folder limit can follow users into Claude Enterprise**

An administrator migrating Claude Desktop from a cloud provider to Claude Enterprise may find that tasks open with some folders missing and that the migration skipped them. One cloud provider setting carries over and causes this: the folder list in `allowedWorkspaceFolders`. Where the list lives decides whether it counts. If it sits in the deployed policy or profile, Claude Enterprise enforces it and the migration brings only what it permits. If a bootstrap server is its only origin, Claude Enterprise never receives it unless someone copies it into the policy or profile.